The developer of a local-news digest wrote handlers only for opening and reading pages. Any other browser request from Claude falls through a silent `continue`. Most runs work, until one turn includes a `key` call and the following request is rejected.

Dropping the block is the bug. The browser use tool (`browser_toolset_20260801`) offers Claude 27 member tools by default, and the Claude API expects a `tool_result` for every call. When Claude names a member the executor (the code driving the browser) doesn't implement, or one the app disabled, the block should be answered with an error result:

```json
{
  "type": "tool_result",
  "tool_use_id": "toolu_01FkP8rTz6uYh2mNq4LsXw7v",
  "toolset_name": "browser",
  "content": "Error: Unknown or unimplemented member: key",
  "is_error": true
}
```

Because this counts as a failure, later blocks in the turn are skipped and answered with `is_error: true` and `Not executed: an earlier action in this turn failed.`